**Assigning a plain string to `System` won't compile in anthropic-sdk-go**

*I tried `System: myPrompt` with a string and Go rejected it. I also have two chunks of instructions plus several tools that I'd like cached. What shape does it want?*

`System` on `anthropic.MessageNewParams` is a slice, `[]anthropic.TextBlockParam`, so each chunk of instructions becomes its own text block. For prompt caching on the Claude API, set `CacheControl` on the final block of that slice. That one marker caches your tools and the system prompt together.

```go
System: []anthropic.TextBlockParam{
    {Text: roleInstructions},
    {
        Text:         styleGuide, // last block
        CacheControl: anthropic.NewCacheControlEphemeralParam(),
    },
},
```

Here the marker sits on `styleGuide` because it comes last.